Inspect the custom tool names of every agent before taking self-hosted Claude Managed Agents beyond 0.17.0, because one naming pattern blocks an agent from starting sessions on later releases. Where you find it, publish a new agent version with a renamed tool, direct coordinators and clients to it, and let clients recognize both names while existing sessions are still alive. The pattern to search for is a name that begins with `ant__`.